Until the operator has chosen it, a rate recommendation from the merchant agent in Anthropic's commerce-agents repository is delivered in two parts. Claude's written reply carries the explanation of what is driving the rates. The numbers themselves are sent separately, and the pricing-promotions skill names `present_metrics` as the place for them.